**Sessions are stuck after the cluster upgrade, and the cure is risky**

New sandboxes won't start and existing ones won't resume in self-hosted Claude Managed Agents if GKE upgraded to 1.37.2-gke.1325000 before the `v1beta1` move finished and a resource type still records `v1alpha1`. The remedy is the move's fifth step, which makes `v1beta1` the sole stored version, and it might render all objects of a type unreadable. Consult Google Cloud support beforehand. You can skip that only if the fourth step patched every object on 1.36.3-gke.1767000 or a later 1.36 version. The dispatcher's log identifies this condition with `failed to convert object version`.